The chief technology officer of a marketing agency wants every native feature of the Claude API while paying through AWS. Drawing up a system overview for her team, she has to fill in who actually runs the service and where the data gets processed.

For the Claude Platform on AWS, Anthropic operates the service, and data is processed outside the AWS boundary. That holds even though authentication and billing run through AWS. Anthropic calls it a "first of its kind offering for Anthropic," one that gives customers all native Claude API features from day one. The company presents it as a good option for businesses that want the full Claude Platform experience, which matches what the agency is after. Her overview should show Anthropic as the operator and place the processing outside the AWS boundary.